Claude Cowork and Claude in Microsoft 365 (the add-in for Word, Excel, PowerPoint and Outlook) are used together in most real work, and they hand off cleanly because the file is the same in both. Cowork can build the first draft of a deck, which the user opens in PowerPoint and refines with Claude in the slide. Cowork can also pull data into a model, which the user opens in Excel to have Claude investigate an outlier.